How a team can separate the artifacts Claude makes for a single moment from the ones it will keep using, and how it can keep the long-lived ones current, is the subject of a claude.com article published on December 16, 2026. The account draws on the Claude Code team's own practice with documents, dashboards, prototypes and small tools built by Claude. Kevin Martin wrote it, and its title is "How the Claude Code team uses Artifacts."